**I've built auth middleware before, so a quick sanity check: in the Zoom plugin's decision flow, scopes get checked before access to the specific resource, right?**

Yes. The authorization decision flowchart in the authorization-patterns reference of the partner-built Zoom plugin for Claude puts an incoming request through four checks in a fixed order:

1. Is a token present?
2. Is the token valid?
3. Does it have the required scopes?
4. Does it have resource access?

Scopes are the third check and resource access is the fourth. The operation executes only when all four pass, and a "no" at any step ends the flow with an error response. The flowchart describes logic for your own backend, not Zoom's internal authorization mechanisms.